**Tying Claude Code logins to an organization: `forceLoginOrgUUID`**

The Claude Code setting `forceLoginOrgUUID` identifies Anthropic organizations by UUID. It is unset by default, and in that state an account from any organization can log in. The value is either a string with one UUID or an array of strings with several.

The key can go in any settings file, but its effect depends on the file. In a managed source, meaning settings that the organization deploys, it becomes a requirement: claude.ai account logins must belong to an organization that the administrator listed. In a user, project or local settings file, Claude Code doesn't check which organization a login belongs to.

The shape of the value matters separately. A single UUID, from any settings file, pre-selects that organization during a claude.ai or Claude Console login. The following `managed-settings.json` accepts logins from either of two organizations and pre-selects neither:

```json
{
  "forceLoginOrgUUID": ["xxxxxxxx-xxxx-xxxx-xxxx-xxxxxxxxxxxx", "yyyyyyyy-yyyy-yyyy-yyyy-yyyyyyyyyyyy"]
}
```

One side effect applies wherever the key appears. Once any settings file sets it, Claude Code stops offering the keyless Console sign-in in the sessions that the file applies to.

A malformed managed value locks people out. If a managed source holds an empty array, or anything other than a string or an array of strings, users who sign in with an Anthropic account can neither start Claude Code nor complete a login. The message they see names `forceLoginOrgUUID` and directs them to their administrator. When the wrong-typed value is emitted by a `policyHelper`, the outcome differs: the helper's run fails instead.